What goes in the URL and what goes in the headers when requesting Claude Code usage with cURL? The day (`starting_at`), the page size (`limit`) and the cursor (`page`) follow the `?` in `https://api.anthropic.com/v1/organizations/usage_report/claude_code`. The API version `2026-10-21` travels in `anthropic-version`. The credential, an Admin API key held in `$ANTHROPIC_ADMIN_KEY`, is passed to the Claude Code Analytics API through `x-api-key`.

```bash
curl "https://api.anthropic.com/v1/organizations/usage_report/claude_code?\
starting_at=2025-09-08" \
  -H "anthropic-version: 2026-10-21" \
  -H "x-api-key: $ANTHROPIC_ADMIN_KEY"
```